**Q: A colleague's ticket lists two Anthropic AWS accounts, `804820989669` and `915198916910`. Is one a typo?**

Both are real, and they serve different purposes. Anthropic uses `804820989669` to assume the IAM roles for your customer-owned storage bucket in Enterprise Frontier Safeguards (EFS, in beta). It uses `915198916910` to call a customer-managed encryption key in AWS KMS, if a workspace on Claude Platform uses one.

The first account needs an exception when your resource control policy (RCP) denies AWS STS actions to principals outside your AWS organization. Add the second account as well when a workspace uses a customer-managed key in AWS KMS and the RCP's deny statement covers AWS KMS actions. Both IDs belong in one `aws:PrincipalAccount` list.